Reusable content in a Claude request is not limited to text, and neither is caching. Within `messages.content`, a user turn's images and documents qualify, as do text, tool use and tool result blocks from both user and assistant turns. Outside the messages, `system` content blocks and the definitions listed in `tools` qualify too. Prompt caching stores these elements either through automatic caching or when a developer adds `cache_control` to them.